**Q: A colleague says a 16k output cap always wrecks coding results with Claude. True?**

"Always" overstates it. Anthropic ran Claude Fable 5.1 at its default effort on a 100-problem subset of SWE-bench Pro, once per output cap. The model solved 94 of the 100 problems at 16,384 tokens and 94 again at 64,000 tokens, so the tighter limit cost nothing in score there. Your colleague is right about other work: on Anthropic's internal repository-task set, a 16,384-token cap ended 117 Claude Fable 5.1 attempts, and only 9 of them passed. The effect differed between those two workloads. The subset was stratified from a 482-problem set, and its scores aren't comparable with that larger set's.